telnyx-porting-in is a skill in the Telnyx AI plugin, listed in the Claude marketplace on claude.com. It is an offline Telnyx diagnostic for inbound number porting, the process of moving a phone number in from another carrier. The listing gives the case it covers as follows: "A portable number has not moved to the new carrier."